Priya, a platform engineer, stopped Claude's file tools from reading outside her project, but she worries that a shell command could still list her home folder or a mounted drive. In Claude Code, turning on sandboxing alongside this setting (v2.1.257 or later) closes that gap:

```json
{
  "permissions": {
    "blockReadsOutsideWorkingDirectories": true
  }
}
```

With sandboxing on, sandboxed commands lose read access to her home directory and to `/Users`, `/home`, `/root`, `/Volumes`, `/mnt`, `/media`, `/run/media`, and `/srv`.

Three conditions keep the block from reaching sandboxed commands, although the file tools still enforce it. The first is filesystem isolation turned off through `sandbox.filesystem.disabled`. The second is `allowManagedReadPathsOnly` being set. The third is a glob character such as `*`, `?`, or `[` in the path of the directory where Claude Code was started, so a folder named `reports[old]` would leave commands uncovered.